**Q: My `send_email` tool ran with a truncated body. I'm using the SDK's tool runner, which I thought protected me. How did that get through?**

A stream helper's final message can end with a `tool_use` block whose input is incomplete, and several Claude SDK paths can execute it. Older versions of the tool runner (beta) can run that call, so update the SDK first.

An update doesn't close every route. In current releases, `generate_tool_call_response()` / `generateToolResponse()` still runs the incomplete call, and so does adding the turn with `pushMessages()` or `setMessagesParams()`. If your code uses any of these, check first that `stop_reason` is `tool_use` and, on a stream, that `message_stop` has arrived. On Claude Opus 5.6 and Claude Sonnet 5.6, discard a turn that ends in `schema_enforcement_failed`.